**From one switch to two layers: how Claude Platform's geo controls evolved**

Before the current data residency controls, an organization that wanted Claude inference kept in the US opted out of global routing. The opt-out sat at the organization level and restricted every request to US-based infrastructure.

Two mechanisms now do that work. The first operates on single API calls: `inference_geo` accepts `"us"` or `"global"`, which gives developers request-level flexibility. The second operates on workspaces: in the Claude Console, `allowed_inference_geos` limits which geographies requests may use, and `default_inference_geo` supplies one when a request names none. Because these settings bind all API keys in the workspace, they are the tool for enforcing a policy.

| Layer | Control | Reach |
| --- | --- | --- |
| Legacy | Global routing opt-out | Whole organization, US only |
| Request | `inference_geo` | One API call |
| Workspace | `allowed_inference_geos`, `default_inference_geo` | Every key in the workspace |

Organizations that had opted out were carried over automatically. Their workspaces received `allowed_inference_geos: ["us"]` and `default_inference_geo: "us"`, which is the new equivalent of the old setting. No code had to change, existing data residency requirements remain enforced, and requests made with those workspaces' keys continue on US-based infrastructure.

Model generation marks the edge of the per-request layer. Models earlier than Claude 4.6 don't support `inference_geo`, and a request to one of them that includes the parameter fails with a 400 error. They are billed at standard pricing, and the migration had no effect on what legacy models cost.